**Uncertain tasks and task parameters**

Sometimes a developer can't say ahead of time exactly which task Claude will be handed, or what the parameters of that task will be. A workflow, with its series of steps decided in advance, isn't the recommended fit for that uncertainty. The better approach is to provide Claude with a goal and tools, then let it work out how to accomplish the goal. That approach is an agent.